**The API-set pin and saves made in claude.ai**

An API-set pin is what every successful served-version change (`POST /v1/organizations/plugins/{plugin_id}`, Claude Enterprise Plugins API) leaves on a plugin. While it holds, saving the plugin in claude.ai does not alter the version members are served. That lasts until one of two things happens: someone chooses a version in claude.ai, or a publish into the plugin goes through. Neither event unpins anything; the plugin remains pinned after both.